**Set up Health Connect a couple of days ago and asked Claude for Android about my sleep trends. The answer was pretty thin. Did I break something?**

Possibly nothing is broken. Health Connect is the Android platform that gathers data from your fitness apps and wearables, and Claude reads your health data from it. If you've only just begun using it, there may be too little historical data for trend analysis. It's still worth ruling out other causes: this beta feature needs a Pro, Max or Ultra plan, a US location and Android 14 or later, and Claude needs access to your sleep data under Settings > Apps > Health Connect > App permissions > Claude.